**Auditing our Anthropic linked accounts against our Google Cloud inventory, which is keyed by project ID. Nothing matches. Did someone link the wrong projects?**

A mismatch alone doesn't mean that. Anthropic's Verification Portal uses two different Google Cloud identifiers at two different moments. When you start a link, the form wants the project ID, not the project number. Once the project is linked, the portal lists it by project number, not by the ID that was typed in.

To run the audit, add each project's number to your inventory and compare those with the entries at https://portal.anthropic.com/linked-accounts. If one does prove to be a project that shouldn't be there, unlinking it goes through your Anthropic account team or Anthropic support.